Auto-reload in the Claude Console is triggered by the purchased credit balance alone. When that balance reaches the threshold that the organization has set, a reload takes place. The Claude API credits included with a Max, Ultra, or Team plan aren't part of the calculation, so having some of them left doesn't prevent the reload.